Recovering an M5Stack board that was disconnected mid-flash does not call for opening the case. The disconnect leaves internal flash inconsistent, which is why the device should stay plugged in during FLASH, particularly on native USB. The mask ROM, however, lives in silicon, outlasts a corrupted flash provided the USB PHY is intact, and can usually be reached with BtnG0 alone or the full BtnG0+BtnRST sequence. Repeating the idempotent `m5-onboard go` enters download mode, flashes and pushes apps again, according to the m5-onboard skill in Anthropic's cwc-makers plugin.